**Reverse index: from a field name to the ID it holds in Claude Tag events**

Look up a field that you see in a Claude Tag Activity Feed event to learn what its value identifies. The Claude Tag API is a beta for Claude Enterprise organizations.

**`agent_id`**: a Slack channel or workspace, as an agent ID prefixed `cagt_`. The Claude Tag API never returns this ID in a response.

**`cascade_trigger_credential_id`**: a Bundle credential's `id`, in `ccr_agent_proxy_rule_deleted` when the credential was deleted with the API.

**`credential_id`**: a credential's `id` in `ccr_agent_proxy_credential_created`, `ccr_agent_proxy_credential_updated`, and `ccr_agent_proxy_credential_deleted`. In `ccr_agent_proxy_credential_rotated`, it is the `id` after the change.

**`injected_credential_id`**: a credential's `id` in `ccr_agent_proxy_rule_created` or `ccr_agent_proxy_rule_updated` for a credential. A domain entry's event leaves it unset.

**`previous_credential_id`**: the `id` a credential had before the change, in `ccr_agent_proxy_credential_rotated`. That event is recorded when the secret is replaced outside the Claude Tag API.

**`profile_id`**: the Bundle's `id` in `ccr_agent_proxy_` events, except for some replaced secrets.

**`rule_id`**: for a domain entry, the entry's own `id`, in the rule created, updated, and deleted events.

**`scope_id`**: the agent ID again, under the name used by `ccr_agent_proxy_profile_bound` (Bundle attached) and `ccr_agent_proxy_profile_unbound` (Bundle detached). An attach made with the API records the bound event and no other.

**`slack_team_id`, `slack_channel_id`**: Slack's own IDs, in `ccr_agent_slack_binding_created`. The channel ID is empty for a workspace. Use this event, if the feed recorded one, to translate a `cagt_` ID.

Prefixes help too. A value starting with `apikey_` is the ID of an Enterprise Admin API key, and it identifies the `api_actor` that is the actor of an event from the Claude Tag API.